Elena, a freelance web developer, ticked the box to remember her password for a client's server and now wants Claude Desktop on Windows to drop it.

A saved password for an SSH remote session is deleted from the connection's settings:

1. In the environment picker, hover over the connection and click its gear icon.
2. Click **Edit connection…** if it appears.
3. Next to **Password saved**, click **Forget**.

If **Forget** is hidden on a version before Claude Desktop 18.19841.0, Elena removes the connection instead. That deletes the password unless another connection in the app has the same **SSH host** and **SSH port**. If the connection comes from `sshConfigs`, she updates Claude Desktop.